**Answering Claude's questions and keeping the skill file**

When Claude Desktop for Claude for Government shows you a former shared project's steps, rules, and files and asks about them, tell it which ones to keep, and leave passwords and private details out of your replies. What comes back is a file containing the skill, along with suggested test requests for trying it. To keep the skill, use the Save button on that file. This exchange is the middle of replacing a shared project with a skill.